Greeting-card verses are the product of a small print shop's Java tool. For an experiment, its author wants to send one bare word for a request setting that is documented as a list. In the Anthropic Java SDK, a documented JSON body parameter can take a value that isn't documented, or that the SDK doesn't support, when the value arrives as a `JsonValue`, the SDK's raw JSON type.

```java
import com.anthropic.core.JsonValue;
import com.anthropic.models.messages.MessageCreateParams;
import com.anthropic.models.messages.Model;

MessageCreateParams params = MessageCreateParams.builder()
    .maxTokens(1024L)
    .addUserMessage("Hello, Claude")
    .model(Model.CLAUDE_OPUS_5_6)
    .stopSequences(JsonValue.from("STOP"))
    .build();
```

Here `stopSequences` holds a string where a list is documented, purely as an illustration of the technique. Three parameters on a Messages request are off limits: `model`, `maxTokens` and a non-null `thinking` value. Because the SDK reads those before sending, `create()` and `createStreaming()` throw an `AnthropicInvalidDataException`.